# A Conversation About the Baseline

*Two engineers are preparing a research agent on Claude Mythos 5.2, called through the Claude API. The model has preserved thinking: each `thinking` block is tied by its `signature` to the conversation that produced it, and rewriting earlier turns invalidates the block.*

**Ines:** Our harness trims old tool results, so we have to fix it. How do we show that the fix didn't hurt quality?

**Tom:** We have an eval, which is the precondition for the three-arm protocol. Arm 1 is the harness we ship now. Arm 2 is the same harness with `drop_block`, which loses the invalidated reasoning so the request doesn't fail. Arm 3 is the repaired harness, also with `drop_block`.

**Ines:** I'll queue up all three.

**Tom:** Only two. Arm 1 is the number the eval already gave us for the current harness. There's no fresh run for it.

**Ines:** Then last week's score goes straight into the report?

**Tom:** After one check. Did any requests in those runs come back with a 400 from the preserved-thinking check? If they did, we can't call that score a clean baseline.

**Ines:** I'll search the run logs. While I'm in there, I wanted to swap out a few weak test conversations.

**Tom:** Not during the experiment. It's an A/B/C comparison, and all three arms must see one frozen set of inputs. Arm 1's score was earned on the current set, so Arms 2 and 3 have to use that set as well.

**Ines:** So I freeze the inputs, clear the logs of 400s as a concern, and then start Arm 2.

**Tom:** Yes, and confirm that those conversations replay thinking blocks. A slice with none proves nothing.